"Picking the right model" is a session from Code with Claude, listed at claude.com/code-with-claude/session/sf-picking-the-right-model. Its listing describes it as covering hands-on techniques for testing models and comparing them against a person's own use case. The stated aim is that attendees can make a confident call about which model to use, and can do so again each time a new release ships.